# How to create the Pinecone index for a Claude RAG agent (Python, LangChain 0.1.11)

A RAG (retrieval-augmented generation) agent pulls knowledge from a store before it answers. The Claude Cookbook tutorial "Claude RAG agents with LangChain v1", published March 14, 2024, uses Claude as the LLM, Voyage AI for embeddings and Pinecone as the vector database. These steps follow its Python code for pinecone-client 3.1.0.

**1. Connect and describe the deployment.** The client takes your Pinecone API key. The index specification names the cloud provider and region.

```python
from pinecone import Pinecone, ServerlessSpec
pc = Pinecone(api_key=PINECONE_API_KEY)
spec = ServerlessSpec(cloud="aws", region="us-west-2")
```

**2. Measure the embedding size.** You need the dimensionality before the index can be created, so embed a throwaway string and count its values. For `voyage-2` the length came back as 1024.

```python
from langchain_community.embeddings import VoyageEmbeddings
embed = VoyageEmbeddings(voyage_api_key=VOYAGE_API_KEY, model="voyage-2")
vec = embed.embed_documents(["ello"])
len(vec[0])  # 1024
```

**3. Create the index if it is missing, and wait for it.** On a first run the name `claude-3-rag` should not be in the list yet, so the block creates it and then polls once a second until its status reports ready.

```python
import time
index_name = "claude-3-rag"
if index_name not in pc.list_indexes().names():
    pc.create_index(
        index_name,
        dimension=len(vec[0]),
        metric="dotproduct",
        spec=spec,
    )
    while not pc.describe_index(index_name).status["ready"]:
        time.sleep(1)
```

**4. Connect and inspect.** The stats call reports the index's dimension and how many vectors it holds.

```python
index = pc.Index(index_name)
time.sleep(1)
index.describe_index_stats()
```